Lena has gone through the attribute mappings for the Claude app in Google Workspace twice, and both point to the primary email. Engineers in her Console organization, which provisions people through SCIM, still cannot reach their seats after signing in with Google.

One field remains: the SAML Name ID. It determines the email sent to Claude at login, and it is separate from the attribute mapping section, so both need checking. In the app's settings in the Google Admin console, Lena opens SAML → Service provider details and confirms that Name ID is set to Basic Information → Primary email. If it is set to a custom schema field or an alias, it may send a different value than SCIM provisioning does, and Claude matches logins to seats only on an exact email string. Enterprise plans that use SCIM need the same check.